**Storage rules for a message thread**

A message thread, part of a beta Claude Messages API feature, is a conversation that the server keeps so that a client can send only new messages on later turns. Its contents are the conversation, the system prompt and the tools. Four rules govern them: they stay in memory, they are encrypted under a server-managed key, they are never written to durable storage, and they are deleted no more than 1 hour after the thread's last use. Message threads are still not eligible for zero data retention.